**With all those agents running, does L'Oréal consider its agentic AI work finished, or is there more planned?**

L'Oréal did not see it as finished. In the Claude Platform case study, the company regarded agentic AI as still in its early stages internally. It planned to expand its agentic capabilities and deepen its partnership with Anthropic, with the aim of maintaining its position as a Beauty Tech leader in the competitive cosmetics industry. Thomas Menard, Head of Agentic Platform and LAB at L'Oréal, said: "The rise of Agentic is starting to be built and we count on Anthropic models to put us at the forefront of Beauty Tech."